# How to change the model, effort and thinking in the Claude app

One menu in the Claude app holds three settings: the Claude model that answers you, the effort it puts into each response, and whether it uses thinking, which is a reasoning step before the reply. The menu opens from the model name next to the send button, where the current model and effort level are displayed. You can adjust any of the three in the middle of a conversation, and the new choice takes effect with Claude's next response.

**Switch models**
1. Start a chat or open an existing one.
2. Click the model name next to the send button.
3. Pick a model, or click "More models" for further options.

**Set the effort level**
1. Click the model name.
2. Click "Effort."
3. Choose a level. The one marked "Default" is the recommended level for that model.

The effort selector is offered for Claude Fable 5.2, Haiku 5.5, Sonnet 5.5, Opus 5.5, Fable 5.1, Opus 5, Sonnet 5, Fable 5, Opus 4.7, Opus 4.6 and Sonnet 4.6.

**Turn thinking on or off**
- If the model has effort levels, click its name, mouse over "Effort" and switch the toggle labeled "Thinking" (or "Extended"). Models whose thinking is always on show no toggle.
- If the model has no effort levels, click its name and switch the "Extended" toggle.

**On iPhone**
The model name sits in the message box, and if you can't see it, tap the box first. Tap the name, then tap a model or "More models." Effort is in the same list: tap "Effort" and select a level. Some models have no effort levels.